# Memo to a new operations colleague: when Anthropic's word decides

Most of our work with Enterprise Frontier Safeguards (EFS) and zero data retention (ZDR) on Claude Platform runs on user profiles, workspaces and status fields. Four situations depend on communication with Anthropic instead.

## We ask first

**Unmarked customers under Access Transparency.** A customer who is ineligible for EFS, or who gets neither EFS nor ZDR from us, has a user profile that we don't mark as eligible. We create it if none exists, and their requests carry its ID through the workspace without EFS. If Access Transparency is on for that workspace or for our whole organization, Anthropic can refuse the requests because the profile isn't approved. Ask our Anthropic account team how to serve these customers before any traffic is sent.

**Customers with customers of their own.** When a customer serves Claude onward, the onboarding steps reach only their internal use, and an eligible customer who wants EFS has to tell us which requests are internal. Questions about EFS for their own customers go to the account team.

## Anthropic tells us

**Customers apply directly.** If Anthropic tells a platform that its customers apply directly, that platform neither receives the eligibility list nor marks anyone. Every customer on that path must hold their own bucket and key, and they review their own Safety Cases.

**Stop ZDR.** `programs.efs.status` reports a marked ZDR customer's status, but some refusals are absent from it. Whenever Anthropic says to stop ZDR for a customer, move their requests for models under our ZDR terms to 30-day retention, whatever the field shows.